**How configuration moves the browser toolset's overhead**

The browser use tool's definition overhead, about 6,600 input tokens for `browser_toolset_20260801` with default members, depends on which members are enabled. All four optional members together add about 880 tokens. Disabling members in the entry's `configs` object, keyed by member name, brings the total down, though at least one member must stay enabled. The token counting endpoint estimates the result in advance, and the response's `usage` reports the exact count.

```json
{
  "type": "browser_toolset_20260801",
  "configs": { "left_click": { "enabled": false } }
}
```